**Access to meeting audio, video, transcripts and chat over Zoom RTMS**

Audio, video, transcripts and chat messages from a Zoom meeting each have their own scope under RTMS. Audio access comes from `meeting:read:meeting_audio`, video from `meeting:read:meeting_video`, transcripts from `meeting:read:meeting_transcript` and chat messages from `meeting:read:meeting_chat`. A developer finds them by opening Features, then Scopes, then Add Scopes, and typing "rtms" into the search. The Zoom plugin in anthropics/knowledge-work-plugins names these four as the required scopes for meetings in its RTMS webhooks reference.